**Where a PDF field's label actually lives**

On many real-world PDF forms, wording like "SSN" or "Date of Birth" appears only on the rendered page, beside the box it describes. The field's metadata does not hold it. What the metadata offers may be a machine name such as `Field_7` or `Text1`, or nothing. This observation comes from the command file of `/pdf-viewer:fill-form` in the PDF Viewer plugin (anthropics/knowledge-work-plugins), which counts such fields among its reasons for filling forms visually.